Share is the Claude Slides control that gives other people access to a deck, and until you use it, nobody else can open the deck. It lets you choose who can open it and whether they can view, comment or edit. Anyone you invite needs a Claude account. On Team and Enterprise plans, whether you can share outside your organization is decided by an owner of the organization.